Deloitte's code review evaluation checks how many known bugs a model finds. In it, Claude Opus 5.5 running at its lowest effort setting caught 72% of the known bugs. Claude Opus 5 running at high effort caught 56%. Effort settings determine how much a model reasons, checks and explores before it answers, so in Deloitte's test the newer model found more bugs at its minimum setting than the earlier model found at high.